Losing your logging setup is a risk in the last step of enabling data sharing with Anthropic for Claude Opus 5.6 on Claude Models on Google Cloud (Google managed). Omitting the mask makes the call overwrite the model's other settings. The safe version carries both values:

```text
updateMask = dataSharingEnabledProvider
publisherModelConfig.dataSharingEnabledProvider = ANTHROPIC
```

The step is per location, so a project using both `us` and `global` repeats it for each. The call targets `claude-opus-5-6` and is named `setPublisherModelConfig`.